**Getting project digests that look the same each day**

A daily digest that keeps one consistent, readable layout comes from stating that layout up front. When writing the Slack message to `@Claude` that schedules the digest, list the parts it should contain, for instance a section on what moved, one on what is blocked, and one on work nobody has touched. Naming the format this way is the recommended practice for scheduled project digests in Claude Tag.